**Showing Claude a solved picture before the real one**

A visual task can be set up by demonstration: send one picture whose right answer is already stated, and follow it with the picture that needs an answer. In the Claude Academy course "Claude with Amazon Bedrock", the solved picture was a photo marked as having 11 marbles, and Claude went on to count 12 marbles in the next photo, which was the true number. Supplying a single example image with its correct analysis in this way is called one-shot prompting.